`spare.claimed` is where the TypeScript Agent SDK reports a failed claim of a spare, the waiting Claude Code process returned by the alpha function `prewarm()` (SDK v0.3.282 or later). Attach a `.catch()` handler to it after calling `spare.claim()`. The error message decides the next step: unless it starts with "option_not_applied", the prompt didn't run, and the session should be started with `query()` instead.

```typescript
spare.claimed.catch((error: Error) => {
  console.error("Claim failed:", error.message);
});
```